**The Member label in Organization settings > Plugins**

In **Organization settings > Plugins** of a Claude Team or Enterprise organization, the **Member** mark helps an Owner tell which entry to configure after a member publishes a skill or plugin. The published copy is the one that is not marked **Member**. That unmarked copy is where the Owner sets **Default access** for everyone. If the settings have one **Plugins & skills** page, the list is on its **Inventory** tab.